**The retrieval tool sits unused on some turns**

A product-support assistant has a retrieval tool, but on certain questions it replies from what it remembers and never makes the call. If it runs Claude Fable 5.1 at `low` effort, this is a known difference from Claude Fable 5, which was likelier to search. Raising effort for the whole conversation isn't required. The developer can add system prompt text that pushes the model to verify, or lift effort on just those turns through a mid-conversation effort change.